Three digests are needed to verify a current MCP tunnel release for Claude Enterprise, and Anthropic's release workflow signs three things: the Helm chart and two images. One image is the proxy, `tunnel-gateway`, and the other is the tunnel client, `tunnel-client`. Each digest starts with `sha256:`. The second image has no counterpart in the research preview, because Helm chart 2 from that preview doesn't include a tunnel client image. Finding no `tunnel-client` in a chart 2 deployment is therefore expected and isn't a sign of a missing component.